**What to do when the Claude Code install URL doesn't return the script**

A temporary service disruption, regional routing or a network issue can make the Claude Code install URL deliver a web page, an XML document or an error status. Such problems often pass, so try the same command again after a few minutes. You can also switch install methods, keeping in mind that, unlike the native install, these two don't update themselves by default. On Windows, run `winget install Anthropic.ClaudeCode`. On macOS, run `brew install --cask claude-code`.